After years reviewing business software, a lawyer joins a game studio and suspects that a standard launch checklist will miss rules peculiar to the industry.

The launch-review skill in Anthropic's product-legal plugin (claude-for-legal repository) makes the same point: it calls its default 8-category framework enterprise-SaaS-shaped. It therefore adds overlays, lists of sector-specific regimes, for eight sectors:

- children / minors
- gaming / loot boxes / in-game currency
- financial / fintech
- health
- education
- employment / HR tech
- government / public sector
- consumer / retail / marketing

When a launch involves one of these, the skill tells Claude to ask the overlay question alongside the base-framework question for each affected category and to surface the sector regime before calibrating severity. Its reason: "A launch that checks all 8 boxes but misses a sector regime still ships with a hole." For the studio's launches, the gaming overlay is the one to add.